**Do I have to upload our brand colors and fonts every time I start a Claude Design project? And who decides which system is the default?**

No uploads are needed, provided your organization's design system has already been set up. Each new Claude Design project inherits it automatically, so your brand colors, fonts and components are in place without any configuration. As for control, on Team and Enterprise plans only an Owner or Primary Owner can set the default design system or share one with everyone in the organization.